**The `usage` object in each row of the token usage report**

`usage` holds the metrics for one row returned by the Claude API's beta endpoint `GET /v1/organizations/analytics/usage`, which is unavailable to organizations with HIPAA readiness enabled. Its fields are:

- `uncached_input_tokens`: uncached input tokens processed
- `cache_creation`: input tokens for cache creation
- `cache_read_input_tokens`: input tokens read from the cache
- `output_tokens`: output tokens generated
- `total_tokens`: the count across all token types
- `requests`: API requests in the row's scope
- `server_tool_use.web_search_requests`: web search requests made

The default `order_by` is `total_tokens`, so the default ranking sorts on that field.